`agent-identity` is a directory that has to travel with each upgrade of self-hosted Claude Managed Agents on Docker Compose when agent identity is in use. It contains the key that signs agent tokens. Copy it to the new Compose directory with `cp -a`, putting `sudo` in front if root owns the directory. After the copy, open the new `docker-compose.yml` and make the same `volumes:` edit that you made before.